**We were approved for Anthropic's Cyber Verification Program. Is the security checklist something we pass once and forget?**

No, it is an ongoing obligation. Anthropic's Cyber Verification Program (CVP) Security Requirements say that a customer must both meet and maintain the requirements for each CVP access level it holds. These levels are called "Access Levels", and Defense Access and Red Team Access are two examples. If your organization holds more than one level, you have to satisfy the requirements of each one. The scope covers people and environments alike: the requirements apply to your Approved Users and to your Granted Workspaces. Some requirements are common to all Access Levels, and others are specific to a single level.